Meeting SDK Web and Meeting SDK iOS share a product name, yet a Zoom SDK upgrade plan has to handle them separately. Each product-plus-platform pair forms its own "lane", lanes are not to be mixed, and the exact lane is settled before release collection starts. This rule is the first step of the SDK Upgrade Workflow, a reference file in the partner-built Zoom plugin for Claude.